"Cause proposed, technician still working" tells a report reader something different from "cause proposed, technician step skipped". For that reason the production report shows, next to each cause, whether a technician worked the list, and Claude's output says it in a single line. A confirmed or corrected cause from the technician is recorded as `confirmed`, an ongoing wait as `pending`, and a record added with no technician step (a test, a demo, or "put it in the report now") as `skipped`. The field is `technician_step`, defined in the `breakdown-to-next-report` skill of Anthropic's Claude for Manufacturing plugin.